**Message order for a tool call with Claude on Bedrock?**

Four turns, in this sequence: user question → assistant tool request → tool results → final assistant response.

A time lookup with Claude on Amazon Bedrock shows each turn. The user asks "What time is it?" Claude replies with an assistant message holding a text part and a `toolUse` part, which is its request to run a tool. Your server runs the tool and adds the results as a user message. Claude then produces the final assistant response that answers the question.

When you make the last call, your history therefore holds three messages with the roles user, assistant, user, and Claude's final reply completes the flow as the fourth turn.